# Briefing: `anthropic_beta_workspace` on Claude Platform on AWS

**Subject.** Two values in the `anthropic_beta_workspace` resource of the Anthropic Terraform provider behave differently for organizations on Claude Platform on AWS: the value used to validate an encryption key and the ID of External Storage.

**Background.** Each Workspace has an encryption compartment, which the read-only attribute `compartment_id` identifies. An AWS KMS customer-managed encryption key (CMEK) that isn't bound to a user profile is scoped to that compartment by referencing the value in its key-policy condition. No reference is needed for keys on GCP and Azure, where Anthropic enforces the binding automatically.

**Key validation.** For organizations elsewhere, the key configuration required by the CMEK integration guide includes a separate value used during validation. Claude Platform on AWS has none. When the organization's own key is attached, it is validated against the `compartment_id` of that Workspace. The order of work therefore matters: if the key policy uses the compartment condition, add the value to the policy first and attach the key second.

**External Storage IDs.** The argument `inference_data_privacy.safeguards_storage.external.external_storage_id` normally takes an ID beginning with `estrg_`. Through Claude Platform on AWS, storage whose `provider_config.type` is `aws` has its bucket ARN as its ID instead:

```terraform
safeguards_storage = {
  external = {
    external_storage_id = "arn:<partition>:s3:::<bucket_name>"
  }
}
```

In this pattern `<partition>` stands for the partition of the bucket's region, and `<bucket_name>` for the bucket's name.